# Worked example: reading a List organizations response

An administrator wants to know which kinds of organization appear in the Compliance API's organization list. She calls the endpoint with curl, presenting her compliance API key in the `Authorization` header as a bearer token:

```bash
curl https://api.anthropic.com/v1/compliance/organizations \
    -H 'anthropic-version: 2026-10-21' \
    -H "Authorization: Bearer $ANTHROPIC_COMPLIANCE_API_KEY"
```

A 200 response has this shape:

```json
{
  "data": [
    {
      "created_at": "2025-03-12T18:22:41.123456+00:00",
      "name": "Acme Corp",
      "uuid": "a1b2c3d4-e5f6-4789-a012-3456789abcde",
      "organization_type": "claude_enterprise"
    }
  ],
  "has_more": true,
  "next_page": "cGFnZV90b2tlbl9leGFtcGxlXzE3MzQ1Njc4OTA="
}
```

She begins with the three top-level fields. The organizations themselves are in the `data` array. The boolean `has_more` is `true`, which tells her that records exist beyond this result set. The optional `next_page` field, which can be a string or null, holds the token that fetches them.

Next she reads the type. Acme Corp's `organization_type` is `claude_enterprise`, so it is a claude.ai organization on the Enterprise plan. Had the value been `claude_team`, it would be a claude.ai organization on the Team plan. A value of `claude_platform` would mark a Claude Console organization. Null would mean some other kind, and she would read an unfamiliar value the same way, since new ones can be added.

Position carries information too. `GET /v1/compliance/organizations` orders its results by creation date from oldest to newest. This was her first request, sent with no `page` token, so the first entry in `data` is the earliest-created organization. The most recently created organizations are on the last page, and she has to keep paging to reach them.